After an hour of rechecking values, a developer at a board game publisher still can't finish installing the link from Claude to the playtest feedback database. The setup log for the MCP tunnel in Claude Enterprise shows a 403 with `Tunnel management API is not enabled`.

This is one of two setup errors whose fix is to contact the Anthropic account team. The other is a 400 that concerns the organization's configuration.

Reading the full message matters, since the same status codes appear with causes that the team can handle. A 403 with `Permission denied` calls for running setup with a new token, and a 400 for an archived tunnel calls for a new tunnel. On Helm, the message is visible with this command, with the install's own name substituted if it differs:

```bash
kubectl -n mcp-tunnel logs job/mcp-tunnel-setup
```